**`costBasis` on `ModelUsage`**

`costBasis` names the price table that priced a model's latest request. It is an optional field of `ModelUsage`, the per-model usage type in result messages of the Claude Agent SDK for TypeScript, and it needs Claude Code v2.1.246 or later. The value `list` means list price, `managed` means a `modelPricing` table, and `unknown` means that neither table matched the model ID.

```typescript
// Field of ModelUsage
costBasis?: 'list' | 'managed' | 'unknown';
```